**"Avoid duplication" in skill-creator**

"Avoid duplication" is the skill-creator guide's rule that information should live in either a skill's SKILL.md or its references files, not both. SKILL.md keeps only essential procedural instructions and workflow guidance. Detailed reference material, schemas and examples move to references files, which are preferred for detailed information unless it is truly core to the skill. The guide, kept in the plugin-dev plugin (anthropics/claude-plugins-official), says this keeps SKILL.md lean while making information discoverable without hogging the context window.